A session advisor attached to an agent on self-hosted Claude Managed Agents 0.20.0 blocks that agent after an older release is redeployed: the older release can't start sessions for it. The fix is to take the advisor off every agent that has one. Timing matters, because the removal is done while 0.20.0 is still running, ahead of the outage in which the old release replaces it.